**`/contact_center/outbound_campaign/dnc_lists/{dncListId}/phones`**

This Zoom Contact Center API path manages the phone numbers on a campaign DNC list, with `{dncListId}` identifying the list. It takes three methods. GET lists the numbers, POST batch creates them, and DELETE batch deletes them. The reference in the partner-built Zoom plugin (anthropics/knowledge-work-plugins) places all three operations under the Campaigns tag.

```
GET    /contact_center/outbound_campaign/dnc_lists/{dncListId}/phones   listCampaignDncListPhones
POST   /contact_center/outbound_campaign/dnc_lists/{dncListId}/phones   batchCreateCampaignDncListPhones
DELETE /contact_center/outbound_campaign/dnc_lists/{dncListId}/phones   batchDeleteCampaignDncListPhone
```